**Q: Claude Code just told me "Claude Opus is not available with the Claude Pro plan." Is my install broken?**

Your install is fine. Claude Code shows this error when your active subscription plan doesn't include the model you selected. Run `/model` and choose a model your plan does include. To see which models come with each plan, check claude.com/pricing.

The full message adds a hint for people who changed plans:

```text
Claude Opus is not available with the Claude Pro plan. If you have updated your subscription plan recently, run /logout and /login for the plan to take effect.
```

If you upgraded recently and still get the error, follow that hint and sign in again.